One session at a time is the limit for the agent loop in Anthropic's containerized computer use reference, and a restart or reset between sessions may be necessary. The README lists these limits under weak separation of components, along with the fact that the loop lives in the very container being controlled by Claude. The minimal design is intentional, since the aim is to show the essential loop working against a Linux desktop in Docker, using X11 and VNC. The project in question is the Anthropic Computer Use Demo in anthropics/claude-quickstarts.